**I fetched my agent, flipped the toolset's default policy to `always_ask`, and sent the whole thing back. I figured the default would cascade to every tool, but some kept their old policy. Bug?**

That's expected behavior in Claude Managed Agents on Amazon Bedrock (beta). A `configs` entry, the per-tool setting within a toolset, keeps its permission policy when you read it and send it back. Changing `default_config.permission_policy` in the same request doesn't alter it, and since an entry's policy overrides the toolset's, the old one stays in effect for that tool.

Set `{"type": "always_ask"}` on each entry that shows another policy, update the agent with the full `tools` you want to keep, and read it back to confirm the result.